**Q: I work mostly with the bills we owe and the payments we send out. Which tools in the BILL integration for Claude cover that side?**

Those are the payables tools, and BILL's Claude marketplace listing names six of them:

- `payables_find_payment_by_confirmation`
- `payables_get_bill`
- `payables_get_payment`
- `payables_list_bills`
- `payables_list_payments`
- `payables_list_recurring_bill_templates`

Going by their names, two deal with bills (`payables_get_bill` and `payables_list_bills`), three deal with payments (`payables_get_payment`, `payables_list_payments` and `payables_find_payment_by_confirmation`), and one lists recurring bill templates. Like the rest of the BILL integration, all six have read-only access and run with the signed-in user's BILL permissions.